**Judging single latency changes on a Claude API workload**

A measured latency search weighs many speed changes to a Claude API workload on the project's eval. Model, effort and thinking are swept together first. Every other lever in the plan then gets one measurement of its own.

That measurement is taken against the baseline, meaning the current setup. It is never taken against the pile of changes kept so far, because the order of testing would then decide the verdicts.

Each change is measured by the cheapest route that can see it. Some can be timed on a single request, and some can be sized from logs. Both routes show seconds only and say nothing about quality, so such a change still has to meet the eval once. It does so either inside a combination (a set of changes switched on together) or in the later step that removes each kept change once.

After its measurement, a change receives one of three statuses and a one-line reason:

- **Kept.** The change did its job on this workload. For most changes, that means a shorter wait on the chosen metric. For a change that is a limit, it means that quality held, and the record shows how many tasks the limit ended and the new worst case. A kept change that costs quality or money is a trade.
- **Can't tell.** Quality sits within the noise of the quality bar, or the seconds sit within the noise. The change stays in play where the point estimate is favorable.
- **Dropped.** The change fails the quality bar by more than the noise, fails the limit on the second wait (a wait tracked alongside the chosen one) by more than the noise, or made what it targets measurably worse.